A data analyst is pulling price history for the front-page graphic of a report that starts coverage of a retailer. How far back should she go, and is the stock's own line enough?

According to the report template in the initiating-coverage skill, from the equity-research plugin in Anthropic's anthropics/financial-services repository, Figure 1 on Page 1 is a line chart of the company's stock price performance over 12-24 months with a benchmark comparison. She therefore needs benchmark data as well as the stock's prices. The template shows the figure like this:

```
Figure 1 - [Company Name] Stock Price Performance
[Line chart showing stock price over 12-24 months with benchmark comparison]
Source: Company data, [Firm Name] estimates.
```

The labeling applies beyond this one chart. All charts must have figure numbers (Figure 1, Figure 2, etc.) and source lines such as the last line above.